Four facts belong plainly in a firm payment reminder to a customer who repeatedly pays late: how much is owed, which invoice number it concerns, how many days overdue it is, and when it was originally due. Stating them directly is credited as one reason such an email is effective. That guidance comes from `firm-reminder.md`, the firm reminder example in the invoice-chase skill of Anthropic's Small Business plugin.